# Worked Example: Two Production Problems with the Engineering Plugin

An engineer using Anthropic's engineering plugin from anthropics/knowledge-work-plugins faces two problems in one afternoon and handles each with a different slash command.

**The first problem: errors at checkout.** The engineer wants to find the cause, so they type a description of the problem after the debugging command:

```
/debug Users are getting 500 errors on the checkout page
```

`/debug` starts a structured debugging session with four steps in a fixed order. The session first reproduces the problem, then isolates it, then diagnoses it and finally fixes it.

**The second problem: a service outage.** Here the engineer needs to run an incident response, so they use the incident command:

```
/incident The payments service is returning 503s
```

The `/incident` workflow moves through triage, communication, mitigation and the postmortem, which is the written account produced after an incident. Along the way it triages severity, drafts communications and tracks the timeline. It generates the postmortem once the incident is resolved.

**Knowledge that needs no command.** The plugin also has skills, domain knowledge that Claude uses automatically when relevant. Three of them bear on an afternoon like this one. The `incident-response` skill covers triaging and managing production incidents, with status updates, runbooks and postmortems. When the engineer turns to the code of a fix, the `code-review` skill looks for bugs, security issues, performance and maintainability. If the follow-up involves redesigning a service, `system-design` covers architecture diagrams, API design and data modeling.